Required Consents is a block in the status report produced by the integration-management skill of Anthropic's claude-for-legal corporate-legal plugin. It tracks the counterparty consents named in the purchase agreement (PA), showing the deadline with days remaining and counts for obtained, in negotiation, outreach sent, not started and refused. Two flags follow the counts:

```
⚠️ AT RISK: [counterparty] — deadline in [N] days, no response to outreach
⚠️ REFUSED: [counterparty] — PA obligation not met; escalate to outside counsel
```